**Troubleshooting: Compliance API errors in a linked Console organization with Enterprise Frontier Safeguards**

This entry covers a Claude Console organization that sits under a Claude Enterprise parent organization and has accepted the Enterprise Frontier Safeguards (EFS) and Enterprise Data Controls terms.

*First check: is the API on?* In the Claude Console, the Compliance page (`platform.claude.com/data-controls/compliance`) should show the **Compliance API** toggle locked on. The Admin API gives the same answer: Get Compliance Settings returns `enabled` in `state.type`.

*Symptom: "Insufficient scope: Activity Feed" or "Key not restricted to the organization".* A key that predates the acceptance of the terms can fail with either error. Create a new Console Admin API key. It will be restricted to this organization and unable to read the others under the parent.

*Symptom: a 403 on users, groups, roles, chats, files or projects.* The caller is using a Console Admin API key, and that key type cannot carry the scopes these endpoints need.

*Symptom: a 400 "Compliance API not enabled" on the same endpoints.* The key has the right scopes, but the parent organization's Compliance API is off. In that state, only the Activity Feed, transparency log, Safety Cases, Safety Notices and flagged message endpoints respond, so changing keys will not open these endpoints.

*Reading a scope error.* When a call goes beyond what the key allows, the 403 body lists both sides:

```json
{
  "error": {
    "type": "permission_error",
    "message": "Missing required scopes. Got: ['read:compliance_activities'] Needed one of: ['read:compliance_user_data', 'read:org_audit']"
  }
}
```

`Got` holds the scopes on the key, and `Needed one of` holds those that the endpoint accepts. Delete endpoints label the second list `Needed` instead.